Three problems can remain after Claude is connected to tools through the Model Context Protocol (MCP): guessing where to look, formatting data before checking that everything has been gathered, and generic results that need editing. Anthropic's December 2025 article on skills and MCP servers says skills address them by recording which sources matter for which tasks, spelling out the sequence of steps, and setting a team's standard for structure, detail and tone. Anthropic labels the resulting benefits clear discovery, reliable orchestration and consistent performance.